# Decision guide: does Claude Code 2.1.326 address your problem?

If you run a version of Claude Code older than 2.1.326 (November 16, 2026), compare your situation with the cases below. `claude --version` shows what you have installed.

**You change settings with `/update-config` in the terminal.** The release matters if context is tight. The command used 93,000 tokens of context before and about 13,000 after, a difference of roughly 80,000 tokens. Rejections also became narrower, because a rejected settings edit quoted only the changed settings.

**You use Claude in Chrome for long batches.** A long `browser_batch` call was given 150 seconds to answer instead of 90, so that fewer finished results are lost. The gain applies to calls that finish between those two marks. The limit was raised and not removed.

**You call MCP tools from cloud sessions.** The relevant case is a call through the session's proxy that is cut off after it was sent. In 2.1.326 the error told Claude that the outcome is unknown. This improvement was specific to cloud sessions.

**Teammates report "Unknown command" for a command that exists.** The command may be off for their provider or their sign-in, or an environment variable such as `DISABLE_TELEMETRY` may have turned it off. The release replaced the "Unknown command" reply with the reason. It changed the explanation, so the command stays off under the same conditions.